**Where does an uploaded file end up inside the container for an Anthropic deployment I'm reading with Terraform?**

Look at the `resources.file` entry of the `anthropic_beta_deployment` data source in the Anthropic Terraform provider. A deployment is a configured instance of an agent, and its `resources` list describes what gets attached to the sessions created from it. A file entry carries two attributes, both read-only. The first, `file_id`, is the ID of a previously uploaded file. The second, `mount_path`, is the path in the container where that file is mounted. By default `mount_path` is `/mnt/session/uploads/<file_id>`, with the file's own ID as the last path segment.